A thinking block, on Claude models with preserved thinking such as Claude Sonnet 5.6, is tied to the messages that preceded it. The Claude API verifies this with the prefix check, which a request fails when something earlier in the conversation has changed. If client code swaps older turns for its own summary, or simply deletes them, the messages that the remaining thinking followed are gone. Every kept turn's thinking then fails the check, even though those turns were never edited, and the request can get a 400 error.